# Support reply: "The session link you sent me doesn't open"

*An example answer from a platform engineer to a colleague on a product team.*

Hi Priya,

The link points into the session viewer of the Claude Console, the no-code tool for inspecting what an agent did in a Claude Managed Agents session (the feature is in beta). That viewer is accessible only to Developers and Admins, so please check your role first.

You also asked about the end of the URL. It is the session's address with this suffix added:

```
?event={event_id}
```

With a real event ID in place of the braces, the viewer opens the session at that specific event. After it loads, you can move elsewhere by selecting a mark on the timeline minimap, which jumps to the event behind that mark.

There is no need to rush on account of the run having finished. Sessions are stateful resources, and their transcripts persist until someone deletes them. On the related retention question: Managed Agents isn't eligible for zero data retention (ZDR), apart from self-hosted Managed Agents under Legacy ZDR.

Your last question was whether the team could see agent activity next to our other service data. OpenTelemetry tracing is the feature for that. Once it is set up, a session's turns, model requests, and tool uses show up in our observability platform. I can open a ticket for the setup if your team wants it.

Marcus